**I run a website, not a plugin. Am I right that I can still offer Claude as a sign-in option?**

Yes. Anthropic's Claude changelog entry of December 16, 2026, which introduced signing in with a Claude account as a beta, says developers can add Claude as a sign-in option to a plugin, an app, or a website. The route has two parts: create an app in the Claude Console, then follow the steps in the docs. Keep the beta's limits in mind when planning the integration. Signing in with Claude handles account creation and login only, and the beta is available on the Free, Pro, Max, Ultra, and Team plans.